The first draft of a config line at a furniture marketplace reads `Seller_Tools: https://sellers.example.corp/mcp`. Its author wants Claude to reach the internal seller-tools server, and a reviewer flags three problems.

The line is a route for an MCP (Model Context Protocol) tunnel in Claude Enterprise, meaning a name mapped to an internal server. The tunnel stack needs at least one route, and each follows fixed rules. The name uses lowercase letters, digits, and hyphens, so capitals and the underscore have to go. The internal URL has the form `scheme://host:port` with no path, so it needs a port and loses `/mcp`. An `https://` URL also needs `include_system_cas` or a mounted `ca_file` in the proxy settings.

```yaml
seller-tools: https://sellers.example.corp:8443
```

With the route corrected, the developer sets whichever of those two proxy settings matches the server's certificate authority.